# Four setup mistakes in TypeScript desktop drivers, and their fixes

These entries concern drivers, the subclasses of `BetaAbstractComputerToolset20260801` that operate a desktop for the computer use tool. The class is in beta in the Claude TypeScript SDK. `display` and `askUser()` stand for your own desktop wrapper and approval prompt.

### The text-entry method is named `type`

Method names mirror tool names, as with `left_click` and `cursor_position`, except for this one. Rename it `type_`, and write it as a method. Arrow-function fields are the wrong form for any tool.

```typescript
protected override async type_(
  ctx: BetaToolsetCallContext,
  input: BetaComputerTypeInput
): Promise<void> {
  await this.display.type(input.text);
}
```

### An input type is imported from the helpers module

`BetaComputerTypeInput`, `BetaComputerKeyInput` and the other input types come from `@anthropic-ai/sdk/resources/beta`. The module `@anthropic-ai/sdk/helpers/beta/toolsets` supplies the base class, `BetaToolsetCallContext`, `BetaComputerToolsetOptions`, `ToolError` and the result types.

### The constructor raises a configuration error

A driver that implements `type` and `key` was built without `confirm`. Either turn those tools off with `configs` or pass the callback:

```typescript
const desktop = new MyDesktop(display, {
  confirm: (ctx) => askUser(`Allow the "${ctx.member}" tool?`)
});
```

`ctx.member` holds the tool's name. This version asks a person ahead of every call. Read the computer toolset's safety steps before pointing the driver at anything other than a throwaway machine.

### The display closes while a call may still be using it

The order inside `close()` is reversed. The base class goes first:

```typescript
override async close(): Promise<void> {
  await super.close();
  await this.display.close();
}
```

The caller has a matching duty. Pass the instance to `client.beta.messages.toolRunner({ model: "claude-opus-5-6", max_tokens: 1024, tools: [desktop], messages })`, iterate with `for await (const message of runner)` inside `try`, and call `await desktop.close()` in `finally`.